4,096 characters is the default cutoff that Claude Code 2.1.296 set for MCP server instructions and for the MCP tool descriptions it sends up front. The previous figure was 2,048 characters. One group of servers escapes the cut as of Claude Code 2.1.299, which passes their tool descriptions and instructions to Claude whole. Those are Anthropic's own first-party MCP servers, the ones at `api.anthropic.com`.